**Q: When I act as one of our organizations as a tenant admin in Claude for Government, I assumed my edits get logged under that organization's owner. Is that right?**

No, they are recorded under you. When a Claude for Government tenant administrator makes changes in the organization admin portal while acting as an organization, the audit trail records the tenant administrator's own identity as the actor.

The changes themselves apply to the organization you are acting as. For example, if you choose an organization in the organization switcher and move one of its users to a different seat tier, the change lands in that organization, and the audit trail shows that you made it rather than the organization's owner.